**Q: Once I've pruned a Claude model/effort combo as too pricey, is it out for good?**

No. Pruning in the eval-driven cost walk is calibrated deferral, so a pruned cell is set aside without being deleted. A cell is pruned when its projected cost doesn't come in under c*, the cost of the incumbent (the current passing cell). Those projections can be well off. In one measured case a candidate read 2.8× too high because it was projected from an incumbent's token profile at higher effort, and matching the effort showed it cheaper than the incumbent. When your projections recalibrate like that, re-admit the deferred cell to the search.